After switching her invoice-processing service to a newer model, a developer finds that some requests now fail with a 400 error. The failing calls all include a setting that controls how the model picks its tools.

That setting is `tool_choice`, and the cause is its type. On Claude Sonnet 5.5, two `tool_choice` types return a 400 error:

```
any
tool
```

A request to `claude-sonnet-5-5` that uses either type gets the error, so changing from one to the other does not fix anything.

She searches her code for every place where `tool_choice` is set and lists the calls whose type is `any` or `tool`. Those calls have to stop using these two types before they can run on Claude Sonnet 5.5.